Users of Aisha's cloud-cost CLI complained that a plugin hint line appeared when they ran the tool themselves in their editor's built-in terminal. Her code wrote the `<claude-code-hint />` tag, which makes Claude Code offer an install prompt for her official-marketplace plugin, whenever `CLAUDECODE` was set, and IDE extensions set that variable in their integrated terminals.

A narrower signal exists. Starting with v2.1.172, Claude Code also sets `CLAUDE_CODE_CHILD_SESSION=1` in commands run through the Bash tool, the PowerShell tool and hooks. This variable appears only in subprocesses that Claude Code itself launches.

Aisha's users are all on recent releases, so she can require v2.1.172 or later. She switches her check to `CLAUDE_CODE_CHILD_SESSION`. A maintainer who must support earlier Claude Code versions cannot rely on that variable.